`bashOutputMaxChars` in Claude Code (v2.1.261 or later) is worth raising when command output regularly exceeds the default of 30,000 inline characters. A verbose build and a full test-suite log are typical cases. Output beyond the limit goes to a file, and Claude sees only a preview and the path, so a higher value lets Claude read the text without opening that file.

```json
{
  "bashOutputMaxChars": 100000
}
```

Claude Code clamps the number to between `4000` and `128000`.